Before Claude can call a company's system from a Slack channel with a signed identity token, that system has to trust Anthropic as the token issuer and confirm that each token's subject belongs to the right organization. A cloud or gateway administrator configures both. The console work has three steps: connect the system (a gateway, AWS role, Google Cloud identity, or authorization server), put it in a bundle, and apply it to the intended channels. Together these steps set up Claude Tag's Federated agent access.